**Q: I run development at a small charity. My understanding is that the Claude for Nonprofits plugin is purely a tool for drafting grant proposals. Correct?**

No, its range is wider than proposal drafting. Within fundraising, the Claude for Nonprofits plugin supports the work from finding funders through proposals and reports, so it starts before a proposal is written and extends to reporting. Outside fundraising, it takes on work in marketing, hiring, and board support. The plugin, a set of skills and connectors for Claude built with about 30 nonprofits, also helps a team set Claude up with the organization's context and policies.